**What do the buttons under Claude's visual do?**

*Claude made me a lovely orbit animation in our chat, and there are buttons along the bottom for things like angular momentum and escape velocity. I'm nervous to click because I don't want to lose the animation I have.*

Click freely, because the first visual stays where it is. The buttons at the bottom of an inline visual send follow-up prompts to Claude. When you click one, a second visual streams in below the first, built around that narrower question, and you can scroll between the two. A follow-up on angular momentum, for instance, asks why the planet sweeps equal areas in equal times.